**Benefits and tradeoff of tool-based structured output**

Tool-based structured output, in which Claude on Amazon Bedrock returns data as the arguments of a tool call, has four benefits. It is more reliable than prompt-based extraction. The structure is guaranteed to match the schema. Message pre-fills and stop sequences are not needed. Validation is built in through the tool schema. The main tradeoff is complexity, because the developer has to write detailed schemas and handle tool responses.